Two numbers govern opening a CONNECT tunnel: 256 and 10 seconds. The first is the most TLS-terminated tunnels that may be open together, and a CONNECT past it gets 503 ahead of any 200. The second is how long after the CONNECT the TLS handshake may take before the tunnel is shut and its slot released. Both limits apply in `srt-proxy`, the mode in which Anthropic's Sandbox Runtime runs only its HTTP proxy.